The verification paragraph for Claude Sonnet 5.5 is system prompt text that requires a real check before a code change is reported done. At `low` effort it makes skipped or superficial checks rare, with no measurable change in task quality and only a slightly higher cost per task. Its first sentence reads:

```text
When you change code that can be run, built, or type-checked, run a real check that exercises the change before reporting it done: the project's tests, type-checker, or build, or the changed command itself.
```